Roughly 7x more tokens, spent to reach a higher-confidence answer: that is the gap between two paths for the same prompt in an illustration from Lydia Hallie's July 7, 2026 article on Claude Code. The difference comes from an input that travels with the prompt in the request and is weighed on every turn. It tells Claude how thorough and certain to be before calling a task done, using behavior the model learned in training and holds in its frozen weights. That input is the effort level.